**History format checks out, but Claude still calls my tools one by one. What now?**

Weak prompting is another common cause, because default prompting might not be enough to get parallel tool calls (several tool requests in a single response). Add this stronger block to the system prompt of your Claude API request:

```text
<use_parallel_tool_calls>
For maximum efficiency, whenever you perform multiple independent operations, invoke all relevant tools simultaneously rather than sequentially. Prioritize calling tools in parallel whenever possible. For example, when reading 3 files, run 3 tool calls in parallel to read all 3 files into context at the same time. When running multiple read-only commands like `ls` or `list_dir`, always run all of the commands in parallel. Err on the side of maximizing parallel tool calls rather than running too many tools sequentially.
</use_parallel_tool_calls>
```

Claude 4 and later models already make parallel calls by default when a request benefits from multiple tools, and this block pushes harder when that default falls short.